While testing a colleague's MCP (Model Context Protocol) server, QA analyst Adaeze requests events by name, and the command exits `1`. She also isn't sure how the arguments that she types will reach the server.

In the MCP Inspector CLI, `events/poll` treats three cases as a usage error with exit `1`: an unknown event name, an excluded type, and a type that doesn't offer poll delivery. An excluded type is one that `events/list` reports under `excluded` because its `x-mcp-header` annotations are invalid. Running `events/list` shows her the available names and the excluded types.

Values given to `--event-arg` are JSON-parsed when they parse and sent as text when they don't. Here `us-west1` isn't valid JSON, so it goes as text:

```bash
mcp-inspector --cli https://example.com/mcp --protocol-era modern \
  --method events/poll --event-name deploy.completed --event-arg region=us-west1
```

Both methods need the 2026-07-28 protocol or later.